"What if it books the wrong dates?" asks an accountant who is thinking of requesting time off through Claude. Her firm uses Darwinbox for HR. Write actions in the Darwinbox MCP server, meaning those that file or change something, use a review-then-submit flow. Claude shows the details and asks for confirmation before anything is filed in Darwinbox. When the accountant asks for leave, she first sees the details of the request and can check them, and the request is filed only after she confirms. The same flow applies to the server's other write actions, and each one runs as her under her existing Darwinbox role permissions.